"I ran the sizing function, and the file is still 1075×1520," reports the developer of a rental move-out checklist app that has Claude locate ticked boxes on scans. Anthropic's Python `resized_size` helper never touches pixels; it returns the dimensions Claude would resize to:

```python
import math

def count_image_tokens(width, height):
    return math.ceil(width / 28) * math.ceil(height / 28)

def resized_size(width, height, max_edge=1568, max_tokens=1568):
    def fits(w, h):
        return (
            math.ceil(w / 28) * 28 <= max_edge
            and math.ceil(h / 28) * 28 <= max_edge
            and count_image_tokens(w, h) <= max_tokens
        )

    if fits(width, height):
        return (width, height)
    if height > width:
        resized_h, resized_w = resized_size(height, width, max_edge, max_tokens)
        return (resized_w, resized_h)
    aspect_ratio = width / height
    lo, hi = 1, width
    while lo + 1 < hi:
        mid = (lo + hi) // 2
        if fits(mid, max(round(mid / aspect_ratio), 1)):
            lo = mid
        else:
            hi = mid
    return (lo, max(round(lo / aspect_ratio), 1))

print(resized_size(1075, 1520))  # (924, 1307)

# With a Pillow image:
# image.resize(resized_size(*image.size))
```

The result `(924, 1307)` holds for the standard resolution tier, which the defaults describe. An image library such as Pillow performs the resize, as in the last line. For a high-resolution-tier model, pass `max_edge=2576` and `max_tokens=4784`.